**Fallbacks when the provider has none on the server**

Some API providers do not support server-side fallbacks. To cover those providers, the Anthropic C# SDK gained a middleware that performs fallbacks on the client side. In the Amazon Bedrock package it was added on 2026-06-09, in the release that also brought `claude-mythos-5` and `claude-fable-5`: Anthropic.Bedrock 0.9.0.